**Q: I'm new to this. If I want to dictate a long email using Claude's quick write, can I do it straight in the email draft, or do I need to go to the Claude window first?**

You can do it straight in the draft. Quick write is a dictation feature of Claude Desktop, announced in beta on December 17, 2026, and it types the dictated text wherever your cursor is, including in other apps on your computer. With Dictate anywhere turned on under Settings > Desktop app, click into the body of the email, hold Right Command on macOS or Right Ctrl on Windows and Linux, and speak. The text of your long email is typed at that cursor position in the draft.